# Worked example: a new hire sets up Claude Code with Homebrew and a company gateway

Priya manages her tools with Homebrew, and her organization runs a self-hosted Claude apps gateway. She wants the Claude Code CLI working in the team's repository.

Homebrew has two casks (packages) for Claude Code. `claude-code@latest` tracks the latest channel, so new versions arrive as soon as they ship. `claude-code` tracks the stable channel, which is typically about a week behind and leaves out releases with major regressions. Priya accepts the delay and picks stable:

```bash
brew install --cask claude-code
```

Because Homebrew installations do not auto-update, she sets a reminder to run `brew upgrade claude-code` for new features and security fixes. A colleague who chose the other cask would run `brew upgrade claude-code@latest`.

Next she moves into the project directory and starts a session, with the repository's real path in place of the placeholder:

```bash
cd /path/to/your/project
claude
```

Her admin has pre-configured the gateway URL. As a result, `/login` opens straight on the **Cloud gateway** screen, where she signs in with corporate SSO (single sign-on).

The Claude Code prompt appears, and above it she can read the version, the current model and the working directory. She types `/help` to see which commands are available. The next morning she runs `claude` again and types `/resume` to continue the previous conversation. Should she need to re-authenticate or change accounts, `/login` inside the running session does that.